`Connection closed by UNKNOWN port 65535` from `ssh`, while testing a container `ProxyCommand` entry for Claude Desktop, calls for a check of the container's SSH server setup. In the same terminal, run this with your own machine and container names:

```bash
ssh build.example.com docker exec devbox /usr/sbin/sshd -t
```

If it prints `Missing privilege separation directory: /run/sshd`, create that folder in the container. If it prints `no hostkeys available` and the container does have host keys, add `-u root` after `exec`, both in this command and in the `~/.ssh/config` entry.